To get a person's profile together with verified emails and phones, a Claude Code or Cowork user can start from any of six inputs: a name, an email, a phone number, a LinkedIn URL, an NPI number, or a name combined with an employer. The RocketReach plugin in the Claude marketplace provides this lookup through its enrich-person component.